**Storing chunk text alongside embeddings**

Storing the original text with each embedding is a crucial design decision for a RAG (Retrieval-Augmented Generation) vector database, according to the Claude Academy course "Claude with Amazon Bedrock". An embedding is a numerical vector, so a database that holds embeddings alone can only return arrays of numbers, and those are not useful for generating responses. When each embedding carries its chunk text as metadata, the retrieved chunks can immediately serve as context for the language model.